A museum uses an agent on Claude Managed Agents to write audio tour scripts. Curators watch a live activity feed, and the developer wants one row of it to show what the agent is pondering. The row appears at the right moments, but its text is always blank, and the developer suspects a parsing bug.

The parser is fine. A Managed Agents session reports its activity through session events, and the one that reports thinking is `agent.thinking`. That event has no text. It tells the application that the agent is thinking, meaning that Claude is reasoning through the problem before it answers, and it does not reveal the content of that reasoning.

The feed can still use it. When `agent.thinking` arrives, the application displays a fixed label of its own, such as "Planning the tour", and stops looking for words inside the event.